A job of 250,000 Claude prompts will not fit in one asynchronous submission, and neither will a 400 MB payload. Either one has to be divided across several submissions, because the per-batch capacity is up to 100,000 requests or 256 MB. These figures belong to the Message Batches API (`POST /v1/messages/batches`), the Claude API feature for processing Messages API requests asynchronously.